**Making an instruction apply to all future Claude chats**

Suppose every answer from Claude, in every chat from now on, should arrive as a table. Typing that request into one conversation likely won't carry it to a new chat that has memory off. The request needs to go into Settings, where it becomes a standing instruction. To check it, open another chat, turn memory off for that chat only, and ask a question; the reply should be a table.